**Converting a cURL body for Claude into an `ant` command. I wrote `--max_tokens` and `--messages`, copying the JSON keys. Are the flags named identically?**

Only one of the three matches letter for letter. In `ant messages create`, `--model` corresponds to the Messages API field `model`. The field `max_tokens` becomes `--max-tokens`, with a hyphen. And where the raw body has a `messages` array, the flag is the singular `--message`, given one object with `role` and `content`.

This body:

```json
{"model": "claude-opus-5-6", "max_tokens": 1000, "messages": [{"role": "user", "content": "Hello"}]}
```

turns into this command:

```bash
ant messages create \
  --model claude-opus-5-6 \
  --max-tokens 1000 \
  --message '{role: user, content: "Hello"}'
```

So fix both of yours: replace the underscore with a hyphen and drop the trailing `s`, along with the array brackets around the message.